**Q: Our document pipeline uploads files with the Files API and sometimes points Claude at a hosted document's URL. That should port unchanged to Claude in Amazon Bedrock, right? The Messages API shape is the same.**

The request shape matches the Claude API, but those two input paths don't port. On the `bedrock-mantle` endpoint, where Amazon Bedrock serves Claude through the Messages API, the Files API is not available. URL sources are unavailable too, for images and for documents alike.

Before you migrate, find every place where the pipeline references an uploaded file or supplies an image or document by URL. Those steps need rework for `bedrock-mantle`, even though the rest of the call still goes to `/anthropic/v1/messages`.